The scope named `read:compliance_user_data` opens nine groups of Claude Compliance API endpoints to a key: chats, messages, files, artifacts, projects, sessions, organization users, user preferences and group members. It is selected when creating a Compliance Access Key in claude.ai, the key type with the prefix `sk-ant-api01-...`. Those read endpoints also list the read-only audit scope `read:org_audit` as acceptable, and a key holding neither gets a 403 `permission_error`.